**Q: `/sandbox` in Claude Code says "Sandbox settings can't be changed here". I assumed that meant file permissions, but my project folder is writable. What gives?**

That message points to where your settings come from, so folder permissions are the wrong place to look. The `/sandbox` command, which changes Claude Code's Bash sandboxing settings, stops with `Sandbox settings can't be changed here` when one of these keys is set in managed settings or with the `--settings` flag:

* `sandbox.enabled`
* `sandbox.autoAllowBashIfSandboxed`
* `sandbox.allowUnsandboxedCommands`

Any one of the three is enough to trigger it. A failure to save your change to `.claude/settings.local.json` produces a different message, `Sandbox settings not changed`. To see whether the flag or managed settings is responsible, run `/status` and read the **Setting sources** line.